**My wrapper for the Claude API treats `anthropic-version` as mandatory everywhere. Is it really required when I add someone to an RBAC group, and what value should it have?**

For the Add RBAC Group Member endpoint (`POST /v1/organizations/rbac_groups/{rbac_group_id}/members`), `anthropic-version` is an optional header whose value is a string. Your wrapper can keep sending it, but this endpoint doesn't define it as required. Anthropic's example request for the endpoint includes the header with the value `2026-10-21`, written in curl like this:

```bash
-H 'anthropic-version: 2026-10-21'
```

The endpoint adds a User to an RBAC Group and belongs to the RBAC Groups API, which only Claude Enterprise organizations can use.